**Glossary of terms for Claude eval hill-climbing reports**

These terms belong to `/claude-api hillclimb`, the Claude API workflow that improves a Claude-powered app by running a fixed eval, reading the failures, changing the codebase and running again.

**Analyzer.** The role that reads transcripts between rounds and proposes changes. It is meant to repair the particular cases in front of it, so a score taken on those cases is overfit.

**Attachment.** One object in an `attachments` list. It has a `kind` (for example `pdf`, `html`, `image`, `svg`, `json`, `text` or `file`), a `ref` path and an optional `alt` description. The `ref` is written relative to the flow root, for the full report and the lite report alike.

```json
{"kind":"pdf","ref":"baseline/inputs/case_3.pdf","alt":"source doc"}
```

**Download chip.** What the full report viewer displays for a kind that it does not render. A docx or pptx file attached as `file` appears this way, with no preview.

**Held-out score.** A score measured on cases the analyzer never read. It is the number that gets reported.

**Inlining.** Embedding an attached file inside `report.html`. The full viewer does this for files under about 2 MB and leaves larger ones as download links, which stops the report from ballooning.

**Render toggle.** The "> Render" control that the full viewer adds automatically to a fenced code block tagged `html`, `svg` or `json` in an assistant turn's `content`. The runner writes nothing extra to get it. It is absent when the same turn has `attachments`.